# One run of a multi-stage slash command, in sequence

Among the uses that the plugin-dev plugin's command-development skill recommends for AskUserQuestion, the tool through which a Claude Code slash command asks the user structured questions, is the interactive workflow that adapts to answers. The others are multiple-choice decisions needing explanation, complex options that require context, multi-select scenarios and preference gathering for configuration. The skill's multi-stage template, a deployment setup command, shows the adaptive case. A run proceeds as follows.

**Stage 1, basic configuration.** The command uses AskUserQuestion to ask about deployment basics, and the answers determine which further questions are needed.

**Stage 2, advanced options.** This stage is conditional. A user who selected "Advanced" deployment is asked about load balancing strategy, caching configuration and security hardening options. A user who selected "Simple" sees none of these questions, and the command applies sensible defaults.

**Stage 3, confirmation.** The command displays a summary of all selections and then asks once more:

```markdown
- header: "Confirm"
- question: "Does this configuration look correct?"
- options:
  - Yes (Proceed with setup)
  - No (Start over)
  - Modify (Let me adjust specific settings)
```

Yes proceeds with setup, No starts over, and Modify leads the command to ask which specific setting should change.

**Stage 4, execution.** Setup steps run from the configuration that the user confirmed.

At each question in the run, the listed options are not the only possible reply. AskUserQuestion adds an "Other" choice automatically, and users can always take it to provide custom input.